**`timeoutSec` and `--timeout=3600`: front-end timeouts for Claude apps gateway**

`timeoutSec` in a GKE BackendConfig and `--timeout` on `gcloud run deploy` control how long the front end of Claude apps gateway on Google Cloud lets a request run. Their defaults cut off long streams: the load balancer backend service behind GKE Ingress stops at 30 seconds, and Cloud Run stops at 300 seconds. On GKE, attach a BackendConfig with a raised `timeoutSec` to the gateway Service. On Cloud Run, deploy with `--timeout=3600`. The sign that either limit is in force is a streaming response that ends after a fixed duration.